**Q: How did Bun's Zig-to-Rust translation rules get written?**

Jarred Sumner, co-founder of Bun and Member of Technical Staff at Anthropic, created the rulebook by chatting with Claude. The rulebook is the document that tells translation agents how to convert the code, and Sumner formed a policy for each area of ambiguity.

He also added a review layer: eight subagents specifically designed to review for 8 different categories of common failure modes. Those categories came from his own intuition. Anthropic described this work in its July 16, 2026 article on large-scale code migrations with Claude Code, where writing the rulebook belongs to step 1 of a six-step process.